Managing 10+ AI agents simultaneously calls for a developer to work as a supervisor, and an on-demand webinar from Anthropic and Augment Code sets out best practices for doing so. Its stated aim is to show an individual contributor how to become the supervisor of AI engineering teams made up of dozens of cloud-based agents. The session is called "Scaling development with remote agents: Best practices and deep dive with Augment Code".